A maintenance planner knows a mill stopped at 02:20 and has not restarted, although it ran well for most of the reporting day. He worries that its good average will paint it green at the morning meeting.

It will not. On the floor schematic of the `daily-production-report` skill in the Claude for Manufacturing plugin, a machine that is currently down is always poor, whatever the day's OEE (overall equipment effectiveness). The plant's thresholds colour OEE only. They never recolour a down machine, a machine with no data or a mapping that is still unconfirmed.

The label is handled carefully too. An ongoing outage has a null duration, since it has not ended, so the mill is drawn as *"down since 02:20"* and never as *"down 0 min"*. The planner sees the start time of the stoppage on the map.